**Q: What's the "↓ 5.5k tokens" thing next to the spinner in Claude Code?**

That number is a live, approximate count of the output the current turn has produced so far. While Claude works in the main conversation, the line beside the spinner can end with an elapsed time and a token count:

```text
Deciphering… (10m 27s · ↓ 5.5k tokens)
```

Here 10 minutes and 27 seconds have elapsed, and the turn has generated roughly 5.5k tokens of output up to this point. The arrow beside the count points down while output arrives or while tools run. Because the figure is approximate and covers only the turn in progress, read it as an indicator for that turn and not as a session total.